Hana manages the office machine on which an agent processes a bakery chain's supply orders. It keeps missing a tiny tick box, and she has full control over that computer's display and browser settings.

Anthropic's guide "Best practices for computer and browser use with Claude" (May 13, 2026; Opus 4.6, Sonnet 4.6, Haiku 4.5 and Opus 4.7) offers her two routes. The first applies because she controls the UI being automated: make the targets larger by using a lower system DPI, zooming in the browser or adjusting UI scaling settings. Anthropic says even a modest increase in size has a disproportionate impact on reliability.

The second avoids clicking. For very small elements such as system tray icons or tiny checkboxes, keyboard shortcuts or tab-based navigation can be more reliable. If her workflow allows it, prompting the model to use keyboard interactions for specific steps can improve success rates.